Signal trends over 90 days and the breadth of adoption across teams are the analysis behind a meeting held to review progress, align on strategy and deepen the relationship with executives. Business outcomes come first in that meeting instead of feature usage, 1-2 surprising stats are surfaced, and the rep brings goals for the next quarter within a forward-looking agenda. The call-types guide of the partner-built Common Room plugin's call-prep skill prescribes this for the Quarterly Business Review, or QBR.